A contract developer tests a small script that adds one sketch to a part. The first version fails outright. After he rearranges it, two sketches appear instead of one, and the value he returned never shows up.

All three symptoms match rules in the CAD adapter reference of the Claude for Manufacturing plugin, which describes the live Fusion connector. A script must define `run(context)`, because top-level code fails. The tool calls `run()` itself, so a script that also calls `run()` at the bottom executes twice, and a write runs twice. The reference puts it this way: "Define it; never call it." Return values are discarded, which leaves `print()` as the only output channel. His fix is to move the work inside `run(context)`, delete the call at the bottom, and print every value he needs back.